Field technicians use Dmitri's troubleshooting app on patchy connections. Whenever an answer breaks off, his Python code asks the question again from scratch, and the technician watches the same opening reappear.

With the Claude Messages API, he can keep what arrived and request only the remainder. The new streaming request carries two user messages: the original question, then the saved text with a request to continue. Here `client` is `anthropic.Anthropic()`, `question` is the technician's question, and `saved` is the received text without its last word:

```python
with client.messages.stream(
    model="claude-opus-5-5",
    max_tokens=1024,
    messages=[
        {"role": "user", "content": question},
        {
            "role": "user",
            "content": (
                "Your previous response "
                "was interrupted and ended with "
                f"{saved} Continue from where "
                "you left off."
            ),
        },
    ],
) as stream:
    rest = ""  # the resumed text
    for text in stream.text_stream:
        rest += text
```

Dmitri then joins `saved` and `rest` into one reply and redraws the screen from it. The example uses Claude Opus 5.5. The method works for text only, on Claude 4.6 and later models.